A machine learning lead at an insurance software vendor faces the same chore with each model release: his tests go stale, and nobody can say which workflows deserve the newest model. He needs a measuring tool that reflects his own product and keeps working after an upgrade. Anthropic's webinar "Building on the Claude Platform: Claude Fable 5 and model orchestration patterns" teaches developers to build an eval suite, a set of evaluations, for this purpose. The suite is built from the developer's own tasks and scoped to them, and it is meant to survive model upgrades. The webinar then shows how to use that suite to decide which work moves to Claude Fable 5, so his choice would rest on results from the tasks that his team actually runs.